**Context editing and the memory tool as a pair**

Context editing, a beta feature of the Claude API (header `context-management-2025-06-27`), can remove old tool results from a growing conversation. The memory tool complements it in workflows that would overflow the context window yet still depend on what those results contained. Claude records the details in memory files and consults the files once the results are gone. In a job that edits many files, the memory can hold a summary of the changes already finished. On Claude Opus 5.6 and Claude Sonnet 5.6, the API sends no warning before clearing, so the timing of saves needs testing.